The variant directory name decides whether the report builder used by `/claude-api build-eval` reads a variant at all. A variant is one version of the Claude-powered app under test, and its directory must be called exactly `baseline` or `v<N>`, where `N` is a number, as in `v1` or `v2`. Any other name is ignored. That includes `variant_a`, and it includes `v1-better-prompt` even though that name starts with a valid prefix. The builder raises no error when it skips such a directory.